REFERENCE.md in the GitHub repository anthropics/claude-desktop-buddy documents the wire protocol that a maker device uses to talk to the Claude desktop apps over BLE (Bluetooth Low Energy). It covers the Nordic UART Service UUIDs, the JSON schemas and the folder push transport. Makers who build their own device can work from this file and don't need any of the code in the repository.